# Before and after: fixing a middleware signature

A developer registers this closure with the Anthropic PHP SDK, intending it to run around every HTTP request to the Claude API.

```php
use Psr\Http\Message\RequestInterface;
use Psr\Http\Message\ResponseInterface;

$tagger = function (RequestInterface $request, \Closure $next, string $tag = 'web'): ResponseInterface {
    return $next($request->withHeader('x-tag', $tag));
};

$client = new Client(requestOptions: ['middleware' => [$tagger]]);
```

Passing a callable is valid, since the `middleware` option takes callables of the request and `$next` as well as `Anthropic\Middleware` instances with a `handle()` method of the same signature. The flaw is `$tag`. On every call the SDK puts the request's `Anthropic\RequestOptions` in the third position, so the default `'web'` is never what arrives.

```php
use Anthropic\RequestOptions;

$tag = 'web';
$tagger = function (RequestInterface $request, \Closure $next, ?RequestOptions $options = null) use ($tag): ResponseInterface {
    return $next($request->withHeader('x-tag', $tag));
};
```

Now `$options` holds the client's options merged with those of the individual call, which is where a value such as `fallbackState` can be read. It is for reading only: all middleware in the chain and all retries of the request see the same object.

Retries matter here because the closure runs inside the SDK's retry loop, once per HTTP attempt. If the tagger later needs to cause a retry, it has two means. It can invoke `$next` more than once to send follow-up requests itself, or it can throw `Anthropic\Core\Exceptions\RetryableException` and let the SDK try again. With no retries remaining, that exception is thrown to the caller unchanged.